Board pages from several business units can arrive looking like one deck, not five, when all of them use the same three-slide structure, materiality line and CFO-preferred framing. In Claude Cowork, a few minutes of conversation captures those standards. After building the slides, prompt: "Make what we've done in this task so far into a skill, or edit the /financial-statements skill with my feedback." The result, which teammates can be given, is a customized skill; `/financial-statements` comes from the Finance plugin.